**Why is Claude Code asking before it enters my worktree?**

*I keep my git worktrees in a sibling folder next to the project. At some point Claude Code started stopping to confirm before moving into one of them. Did I misconfigure something?*

Nothing is misconfigured; the prompt comes from where your worktrees live. In Claude Code 2.1.206, dated July 9, 2026, `EnterWorktree` (which Claude uses to enter a git worktree) was changed to ask for confirmation whenever the target lies outside the project's `.claude/worktrees/` directory. A sibling folder is outside that directory, so you get asked. Version 2.1.361 (January 6, 2027) later added a "don't ask again" option to this prompt in the terminal.